The `exhausted` retry status has a special case on subagent threads in Claude Managed Agents (beta) sessions with async tools. A `session.error` event with that `retry_status` type (`retryStatus` in Java and PHP, `RetryStatus` in C# and Go) can occur because the Messages API can't accept an image, a document, a URL, or a file. On a subagent's thread, the server responds by ending the thread's scripts and closing their calls. This case applies to subagents only, since the primary thread treats an error about such content as a stop.